**Recovery Capabilities in Zero Trust for AI Agents**

Anthropic's guide "Zero Trust for AI agents" treats recovery as a question of time. Its position is that when compromise occurs, speed determines damage. Recovery capabilities exist to bring agents back to a known-good state quickly, which shortens the window in which a compromised agent keeps operating and limits the blast radius, meaning how far the damage reaches.

The guide arranges its controls in three tiers, each building on the one before: Foundation, Enterprise and Advanced. Recovery has one capability at each tier.

At Foundation, the capability is documented rollback procedures. An organization writes down the steps for restoring earlier agent versions, tests those steps periodically, and keeps previous versions available so that restoration is rapid. The guide attaches a warning: procedures that have never been tested fail when they are needed most.

Enterprise adds automated rollback with health checks. Deployment is automated and verifies agent health, a failed health check triggers a rollback automatically, and a deployment history is maintained so that reversion is quick. According to the guide, this takes human reaction time out of the equation and catches compromised or failing agents before operators notice them.

The Advanced capability is self-healing systems with automatic remediation. Agents restart on their own after a failure, circuit breakers isolate components that are failing, and replacement agents are provisioned automatically when recovery does not succeed. Self-healing removes the need for intervention entirely, yet the guide cautions that the fundamentals still matter: "If you cannot reliably roll back to a known-good state, no amount of automation will save you."